**HIPAA status for async tools on the Messages API?**

Not eligible. Async tools, which let your application report a slow tool call as running and send Claude the result later, have no HIPAA eligibility. That covers `/v1/messages` requests that use the wait tool or contain `status: "running"` tool results.

Don't infer otherwise from the feature's other data handling status. Async tools are eligible for zero data retention (ZDR), but ZDR and HIPAA are tracked separately, and a yes on the first does not carry over to the second. The ZDR eligibility also has limits of its own: restrictions apply to Covered Models, and it is absent on a message thread, where the thread's retention governs the conversation.